**One connection instead of thirty**

A drone-inspection service written in Java has an agent assess roof photos with dozens of helper agents at once. The developer plans a connection per helper to track status, plus a public endpoint to receive progress callbacks.

Status tracking needs less than that in Claude Managed Agents (beta). The job is a workflow run, an execution of a program the agent wrote, and each helper works in its own session thread. Run events arrive on the session's event stream, which is the primary thread's stream. Status events from the run's threads come through that same stream, and each names its thread in `session_thread_id`. The Java SDK calls the field `sessionThreadId`. PHP uses `sessionThreadID`, and C# and Go use `SessionThreadID`.

The callback endpoint would stay silent, because run events don't trigger webhooks. The alternative to streaming is listing the session's events, which returns them too.